Four ways of writing prompts for Claude are taught together in Claude Academy's "Claude with Google Cloud's Vertex AI" course: write clearly and directly, be specific, give the prompt structure with XML tags, and supply examples. These lessons come after the course's material on prompt evaluation and before its material on tool use, in the module titled "Prompt engineering techniques".